**How the advisor tool gets called**

Once the advisor tool (beta) is in a Messages API request's `tools` array, the executor model, which is the one performing the task, determines when to call it, as it would with any other tool. The call takes the form of a `server_tool_use` block with `name: "advisor"`. Its `input` is empty. The work is split this way: the executor signals the timing, and the server supplies the context that the higher-intelligence advisor model reads.